**I'm new to this plugin and haven't talked to a lawyer yet about our contractor plan. What will the claude-for-legal worker-classification skill give me to take to one?**

For a non-lawyer who has not reviewed the classification with an attorney, the `worker-classification` skill in Anthropic's claude-for-legal employment-legal plugin has Claude provide a brief with seven items:

- the arrangement as described (work, control, economics, structure)
- the jurisdiction and which tests were applied
- test-by-test results with cites and currency, meaning the date as of which each test was verified
- the gap analysis, marked 🔴 for significant risks, 🟡 for weaker points and ✅ for clean factors, with the weak prongs called out
- open questions and what is unresolved
- what could go wrong
- what to ask the attorney